Coordinates, image limits and a set of 17 tools come into play when Claude works from screenshots of a desktop, and they belong to the computer use tool. A `browser_state` block and member tools come into play when Claude works on webpages, and those belong to the browser use tool. An agent that combines the beta computer toolset and browser toolset from the Python or TypeScript SDK has two sets of security considerations to review, one per tool.